**Before the first request to Claude**

A developer who wants a script or application to send messages to Claude needs one thing before making a request: an API key. That key is obtained from the Claude Console, which lives at platform.claude.com. With it in hand, the developer can move on to installing the Anthropic TypeScript SDK and making a `messages.create` call. The same Console is also the place to add credit once the small amount of free credit given to new accounts has been used.